**Starting one dev server and running an automation script against it**

Suppose an app is served by `npm run dev` on port 5173 and a Playwright script called `your_automation.py` should run against it. One command line covers both: the server command goes after `--server`, the port number after `--port`, and the script's command after a bare `--`. The tool that accepts this form is `scripts/with_server.py`, bundled with the webapp-testing skill in Anthropic's anthropics/skills repository.

```bash
python scripts/with_server.py --server "npm run dev" --port 5173 -- python your_automation.py
```